**How to remove a Plugin's installation setting with curl (Claude Plugins API)**

These steps delete an organization-owned Plugin's own installation setting through the Remove Plugin Installation Setting endpoint.

1. Confirm that the organization is eligible. The Plugins API serves Claude Enterprise organizations only. It is unavailable to Claude Platform (Claude Console) organizations and to any organization that has HIPAA readiness enabled.

2. Put an Admin API key with the `write:plugins` scope in `ANTHROPIC_API_KEY`. That is the credential the endpoint accepts.

3. Set `PLUGIN_ID` to the Plugin's ID. Set `TARGET` to `organization` for the organization-wide setting, or to an RBAC Group's ID for that group of members.

4. Send the request:

```bash
curl https://api.anthropic.com/v1/organizations/plugins/$PLUGIN_ID/installation_settings/$TARGET \
    -X DELETE \
    -H 'anthropic-version: 2026-10-21' \
    -H "Authorization: Bearer $ANTHROPIC_API_KEY"
```

This command omits the `anthropic-beta: ce-plugins-2026-09-01` header, which the endpoint accepts but does not require. Because the beta header is absent, the `anthropic-version` line has to stay: a request without the beta header must send `anthropic-version`.

5. Read the confirmation. A successful call answers 200 with a `DeletedPluginInstallationSetting` object:

```json
{
  "plugin_id": "plugin_01JyHfbRkZvD1gW7oTqXc3Ne",
  "target": {
    "type": "organization"
  },
  "type": "plugin_installation_setting_deleted"
}
```

The object has no ID of its own. It names the Plugin in `plugin_id` and the target in `target`, a `PluginInstallationTarget`, while `type` is always `plugin_installation_setting_deleted`.